Keeping Claude from sending a billing question to a project lookup tool is a matter of stating boundaries. With the Claude Messages API, a developer writes when a tool applies, when it doesn't, and which tools handle the excluded cases. A project tool can say, for example, that it returns no permit or invoicing information and that `get_permit_status` or `get_billing_summary` should be used for those. This guidance, which helps Claude avoid the wrong tool, belongs in the tool definition's `description`.